**Reference: how Claude's Microsoft 365 connector treats files under sensitivity label blocking**

Sensitivity label blocking is a beta for Claude Enterprise plans in which Owners choose Microsoft Purview labels that Claude must not work with. A "blocked" file below carries one of those labels. An "undeterminable" file is one whose label can't be determined, such as a password-protected file.

| Action in the connector | Result |
|---|---|
| Open or download a blocked or undeterminable file | Claude receives a notice, not the content |
| Rename, move, copy, or delete a blocked or undeterminable file | Refused |
| Replace a file's content | Refused if Microsoft reports any label on it |
| Search SharePoint and OneDrive | Blocked files are omitted when Microsoft's search index holds the label |
| List a SharePoint or OneDrive folder | Blocked files appear by name but can't be opened |
| Open a blocked Word, Excel, PowerPoint, or PDF email attachment | Refused, even if the email isn't blocked |

The replacement rule is broader than the others. It applies to every reported label, blocked or not, because replacing the content could remove the label.

Search filtering depends on Microsoft's index, and the same condition governs blocked emails in a search of a whole mailbox.

The connector checks Word, Excel, and PowerPoint files, PDFs, and MP4 videos. Two groups are refused whatever label they have. OneNote, Loop, and Whiteboard items are refused as long as the list contains at least one label. Among email attachments, password-protected PDFs and encrypted Office files are refused.